Helena, a portfolio manager, arrives at the office early and has a team meeting soon after. She wants a written summary of what happened while she slept and of the events that could move her stocks.

Morning Note is the use of the Equity Research plugin for Claude that fits her routine. The plugin's marketplace listing shows it with this example prompt:

```
Generate a morning note summarizing overnight developments and key catalysts
```

The sentence asks for a morning note with two kinds of content: overnight developments and key catalysts. It names no ticker, company or sector, which sets it apart from the listing's examples for Earnings Analysis (AAPL), Initiating Coverage (Shopify) and Idea Generation (enterprise software). Helena can add the plugin through "Add to Claude" at claude.com/marketplace/plugins/equity-research and enter the prompt before her meeting.